The Adobe Workfront plugin for Claude handles approval templates with four tools:

- `approvals_list_templates`
- `approvals_search_template_by_name`
- `approvals_create_template`
- `approvals_update_template`

By their names, the first lists templates, the second searches for a template by name, the third creates a template and the fourth updates one. Each carries the `approvals_` prefix in the plugin's Claude marketplace listing.